Brewers at a craft brewery type fermentation notes however they like, and a Rust logging tool must store each note with the same three fields. Its author has the layout as plain JSON and no Rust type describing it.

Structured outputs on the Claude API makes Claude's response follow a JSON schema, and the Claude Rust SDK accepts that schema as a `serde_json` value. `JsonOutputFormat::new()` builds the format from a `json!` literal, `OutputConfig::new().format(format)` wraps it, and the builder's `.output_config(...)` method attaches it:

```rust
let format = JsonOutputFormat::new(json!({
    "type": "object",
    "properties": {
        "tank": { "type": "string" },
        "beer_style": { "type": "string" },
        "dry_hopped": { "type": "boolean" },
    },
    "required": ["tank", "beer_style", "dry_hopped"],
    "additionalProperties": false,
}));

let params = MessageCreateParams::builder()
    .model(Model::ClaudeOpus5_6)
    .max_tokens(1024)
    .messages([MessageParam::user("Log this: tank 4, pale ale, dry hopped today.")])
    .output_config(OutputConfig::new().format(format))
    .build();
```

Keep `"additionalProperties": false` on every object, and leave out unsupported schema features, which return a 400 error.